**Welcome note for a new integrations engineer: who runs which Claude platform**

Your first tickets will mention several places where Claude runs, so start by sorting them by operator. Three of them belong to other companies: Amazon Bedrock, Google Cloud Vertex AI and Microsoft Foundry. Claude Platform on AWS has AWS in its name, but Anthropic operates it, and it offers same-day parity. Keep it apart from Amazon Bedrock in your head and in your tickets. The first-party Claude API is the remaining surface.

Google Cloud needs extra care. Anthropic's docs use the name "Claude Models on Google Cloud (Google managed)" for Claude on Vertex AI. A second offering is called "Claude Models on Google Cloud (Anthropic managed)". Anything you read about Vertex AI availability describes the Google managed one, while the Anthropic managed offering's availability is described separately.

Before writing code for Bedrock, Vertex AI, Foundry or Claude Platform on AWS, look up the feature for that platform. A demo that ran on the first-party Claude API proves nothing about the others. If the feature is missing where you deploy, you have two routes: call the first-party Claude API surface, or design the solution another way.

The lookup returns one of four answers:

| Status | Meaning |
|---|---|
| Yes | GA (generally available) |
| beta | Offered as a beta |
| No | Not supported |
| unconfirmed | Not verified either way when the status was written |

Report the last two differently. "Not supported" is a finding, whereas "unconfirmed" records that the question was still open.